Last spring, a clinic's operations lead missed the date for acting on a cleaning contract and found out only when the invoice arrived. He now wants a regular view of which signed agreements are coming up and how much time is left.

His clinic keeps its contracts in PandaDoc, so the `pandadoc-renewal-radar` skill applies. It is included in the PandaDoc plugin in the Claude marketplace and produces a digest, a short summary, of signed contracts approaching renewal or expiry. Each entry gives the counterparty (the other party to the contract), the value and the days remaining.

To build the digest, the skill reads the extracted renewal fields, such as the renewal action deadline, term lengths and renewal type. The operations lead can go through the digest to see which contracts need a decision soonest.